Getting passage-level references for pages that Claude retrieves takes an explicit opt-in on the Messages API. Web search needs no such step because it always has citations enabled, whereas web fetch leaves them off until the tool definition carries `"citations": {"enabled": true}`. Managed Agents' version of web fetch does not offer this setting. The Python SDK request below opts in.

```python
client = anthropic.Anthropic()

response = client.messages.create(
    model="claude-opus-5-6",
    max_tokens=4096,
    messages=[
        {
            "role": "user",
            "content": "Please analyze the content at https://example.com/article",
        }
    ],
    tools=[
        {
            "type": "web_fetch_20250910",
            "name": "web_fetch",
            "citations": {"enabled": True},
        }
    ],
)
print(response)
```